An appliance-repair site condenses service manuals with Claude Haiku 5.5 in weekly bulk runs. A developer proposes stuffing several manuals into each prompt to cut the number of requests and wonders whether that affects cost.

It can. The Message Batches API, which handles Messages requests asynchronously at half of standard prices, has two tiers for Claude Haiku 5.5, divided by prompt length (MTok means million tokens):

| Prompt length | Batch input | Batch output |
| --- | --- | --- |
| Up to 100,000 tokens | $0.05 / MTok | $0.25 / MTok |
| Over 100,000 tokens | $0.25 / MTok | $1.25 / MTok |

The upper tier is five times the lower one for input and output alike. If single manuals fit within 100,000 tokens but combined ones do not, merging them moves those requests to the higher rates. One manual per request keeps the $0.05 and $0.25 prices.